**Authenticating an agent with a Claude Console key**

Giving an agent its credentials takes two steps: get an API key from the Claude Console, then put it in an environment variable in the same shell that will launch the agent. The variable that the Claude Agent SDK uses for this is `ANTHROPIC_API_KEY`, and the syntax depends on the platform. Windows PowerShell users write:

```powershell
$env:ANTHROPIC_API_KEY = "your-api-key"
```

macOS and Linux users write:

```bash
export ANTHROPIC_API_KEY=your-api-key
```